**More access than the job needs**

Lucía, a product manager, has linked several services to her claude.ai account over time, Slack and Linear among them. She is creating a weekly job that only needs to post a summary to Slack, and she assumes the other services stay out of it unless she adds them.

The default is the reverse. A new Claude Code cloud scheduled task (research preview) includes all of her connected MCP connectors, the links that let Claude act in outside services. Claude can use any included connector during a run, and that covers writes as well as reads. Those actions use her linked accounts.

In the **New scheduled task** dialog, Lucía expands **Advanced settings**, opens the **Connectors** tab and removes every connector except Slack before she clicks **Create**.